**A colleague just joined and needs developer access to one Claude workspace. What's the Python call?**

Use the Admin API's workspace members endpoint through the Anthropic Python SDK. The workspace ID is the positional argument, while the user and role go in as keywords. This example expects an `org:admin` access token in `ANTHROPIC_AUTH_TOKEN`, with `ANTHROPIC_API_KEY` unset:

```python
import anthropic

client = anthropic.Anthropic()

member = client.organization.workspaces.members.add(
    "wrkspc_01JwQvzr7rXLA5AGx3HKfFUJ",
    user_id="user_01WxYzAbCdEfGhJkMnPqRsTu",
    workspace_role="workspace_developer",
)

print(f"user_id: {member.user_id}")
print(f"workspace_role: {member.workspace_role}")
```

Substitute your own `wrkspc_` and `user_` IDs. The result carries `user_id` and `workspace_role`, so you can confirm who was added and in which role.